On her first week at a travel booking company, a junior developer called Mei inherits an iPhone codebase with live customer support built in. Several unfamiliar class names appear throughout it, and she wants to know which one is the main object and what the others stand for.

The `contact-center/ios` skill in the partner-built Zoom plugin for Claude summarizes the surface of the Zoom Contact Center SDK for iOS. According to that summary, three names matter first:

- The manager is `ZoomCCInterface.sharedInstance()`.
- The context type is `ZoomCCContext`.
- Items are represented by `ZoomCCItem`.

Mei can search the project for the manager call to find where the app reaches the SDK:

```
ZoomCCInterface.sharedInstance()
```

She can then look for `ZoomCCContext` and `ZoomCCItem` to see where the context and the items are created.